The `/pre-meeting` skill of Anthropic's Claude for Financial Advisors plugin, which prepares an advisor for a client review, has a citation rule for estate and tax data. Each figure is cited to the estate platform (for example Wealth.com) and to its tax year, and Claude is told never to recompute or estimate a figure that it wasn't given. The skill also states a limit on the platform's look-back report: it exists for filed tax returns only, never for a trust, a will or another estate document.